Gwen's C# tool for a bakery asks Claude to name seasonal pastries. The call completes, yet she can't drop `message.Content` into a label, because it is a collection rather than a string.

The Anthropic C# SDK delivers Claude's reply as content blocks, the individual pieces of a message. Each block offers `TryPickText`, which returns true when the block is text and fills an `out` variable with it. Gwen iterates with `foreach` and reads `textBlock.Text` only on success:

```csharp
using Anthropic;
using Anthropic.Models.Messages;

var client = new AnthropicClient();

var message = await client.Messages.Create(new MessageCreateParams
{
    Model = Model.ClaudeOpus5_6,
    MaxTokens = 1000,
    Messages = [new UserMessageParam { Content = "Name five autumn pastries." }],
});

foreach (var block in message.Content)
{
    if (block.TryPickText(out var textBlock))
    {
        Console.WriteLine(textBlock.Text);
    }
}
```

Any block for which `TryPickText` returns false is skipped.